`ToolSearch`, the tool Claude uses first in the build-connector skill of Anthropic's Small Business plugin, has a limited reach. According to the skill's discovery file, it only finds connectors that are already configured for the current session. A miss therefore settles little: a server for the product may exist and simply not have been added yet. For that reason the skill has Claude go on to check the MCP Registry after an empty result.